With a freshly created key ready to go, the developer of a board-game rules explainer opens the settings of her Claude workspace and finds no field for choosing it. She reloads the page and tries a different browser, and nothing changes.

The field she is looking for is the **Encryption key** setting, used with customer-managed encryption keys (CMEK). Its presence depends on how the workspace handles data: only a workspace that retains data has the setting at all. A workspace that doesn't retain data simply lacks it, so reloading can't help.

She needs to select **Standard data retention** for this workspace first. Once the workspace retains data, it has the **Encryption key** setting and she can continue with the key.